**Four conclusions that Compliance API directory data does not support**

Reports built on the Compliance API go wrong when a gap in one response is read as a fact about a person or a role.

*"This member has no saved instructions."* The user preferences endpoint (beta, Claude Enterprise organizations only) renders withheld instructions and unset instructions identically. A member whose instructions are withheld is left out of the default list, and under `include_unset=true` shows `null` for both `conversation_preferences` and `cowork_global_instructions`. Saving new instructions later does not change that. A safe label is "nothing returned".

*"Nothing is withheld, because our organizations never ran a domain claim."* A domain claim asks people to move their personal account's data into an organization or start fresh without it. Withholding follows from starting fresh, from missing the claim's response deadline, or from starting a move of personal data into an organization before September 1, 2026 (UTC). The move needs no claim and need not have finished, and the organization involved can sit outside your parent organization.

*"No `user.id` matches this group member, so they started no sessions."* A member's `user_id` matches `user.id` on local sessions and on user-owned remote sessions. Agent-owned remote sessions place the human's ID in `started_by_user.id`, and that ID is present only when one was recorded.

*"The role has always had these permissions."* List Compliance Role Permissions reports what a role is granted now. Earlier permission changes and role assignments are found in the Activity Feed, under role-based access control activity types such as `rbac_role_permission_added` and `rbac_role_assigned`.